**Q: `BetaContentBlock` and `BetaContentBlockParam` look nearly identical by name. Can I treat them as interchangeable in the Anthropic C# SDK?**

They are separate types for opposite directions. `BetaContentBlock` is what Claude's beta Messages endpoint returns in `BetaMessage.Content`, while `BetaContentBlockParam` is what a request carries. A response block is not assignable to a request block, and C# offers no `.ToParam()` method to bridge them. Build the request type from the response block's `Json` property:

```csharp
var param = new BetaContentBlockParam(block.Json);
```

For a whole reply `resp`, apply the same constructor to every block (this needs `using System.Linq;`):

```csharp
var content = resp.Content.Select(b => new BetaContentBlockParam(b.Json)).ToList();
```

That list can become the `Content` of a `BetaAssistantMessageParam`, with thinking and compaction blocks preserved.